**Q: We declared our public IPv4 range in `gatewayInternalNetworks`. The gateway name also has a private record, which I figured was always fine. Why does `/login` still refuse?**

Declaring a block changes the rule. Once the Claude apps gateway is on a block listed in the `gatewayInternalNetworks` managed setting, every DNS record for its hostname has to fall inside that single IPv4 block, and private and IPv6 addresses get no exemption. Otherwise Claude Code reports `Every address for gateway host <host> must be inside its declared network <block>, and it also resolves to <ip>`. A second site or an IPv6 record on a dual-stack name can cause it. Publish only in-block records for the gateway name on developer machines, or serve a separate internal-only name.